For new hires on a sports-trivia app, a developer is building a glossary that pairs each URL path the app calls with a few facts about it. She has two data handling facts about Claude's prompt-and-reply interface on a sticky note, but no path written beside them.

Both facts belong to `/v1/messages`, the endpoint of the Claude Messages API. It is the applicable endpoint for two statuses:

- Zero data retention: eligible, with restrictions that apply to Covered Models. This covers standard API calls for generating Claude responses.
- HIPAA: eligible, with no additional details listed.

She files both under `/v1/messages`, keeps the Covered Models restriction in the entry, and adds the app's Messages API call in the Python SDK with `claude-opus-5-6`:

```python
import anthropic

message = anthropic.Anthropic().messages.create(
    model="claude-opus-5-6",
    max_tokens=1024,
    messages=[{"role": "user", "content": "Write a trivia question about tennis."}],
)
```